After a dozen urgent notices about ordinary history essays, a social studies teacher admits that she has started skimming past them. She wonders whether toolmakers understand that this happens.

Chris Rohlfs, Staff Data Scientist for AI Trust, Safety, and Quality at MagicSchool, described this pattern to Anthropic. If a moderation tool raises too many flags for perfectly normal content, he said, educators stop looking to it as a meaningful signal. He called precision key for safety, and he meant it in two senses: when there is an issue, and why it is troubling. Rohlfs said MagicSchool's tool had consistently identified real signals of self-harm and mental distress but used to give false alarms as well. He credited the partnership with Anthropic and advances to the moderation system with a 3x reduction in incorrect flagging across key categories.